A logistics company that routes freight with Claude is reorganizing its AWS storage, and the infrastructure engineer wants the Claude workspaces to write to a fresh Amazon S3 bucket. Her first idea is to change the bucket name in the existing CloudFormation stack and redeploy.

The workspaces use customer-owned storage with Enterprise Frontier Safeguards (EFS), a beta feature of Claude Platform in which Anthropic writes Sealed Safety Data to a bucket the customer owns. In that setup, editing the existing stack causes harm: once it points at the new bucket, Anthropic loses access to the old bucket while the old bucket still holds the company's data.

The first step of the move is to create and connect the new bucket separately. With CloudFormation, the new bucket gets a stack of its own. With Terraform, it gets a folder of its own. The old stack or folder stays as it is.